**Q: Writing a gateway in front of Claude in Microsoft Foundry. Which credential types must it handle, and do they route to different hosts?**

Plan for two credential types and one endpoint format. Foundry accepts API keys and Microsoft Entra ID tokens, and requests with either go to `https://{resource}.services.ai.azure.com/anthropic/v1/*`, where `{resource}` is your Foundry resource name.

An API key travels in the `api-key` header or the `x-api-key` header; either one works. Callers who use an Anthropic SDK can give the key to the client instead of setting a header by hand. An Entra ID token travels in the `Authorization: Bearer {TOKEN}` header.

One exception affects your design: for Claude Mythos models, use Entra ID tokens. A gateway that will serve those models needs the token path and can't be built around API keys alone.